Placing current yields within their historical range and identifying the direction of the trend are the two assessments made in step six of the LSEG Financial Analytics Plugin's `/macro-rates` command. Both rest on price history for the benchmark yield RIC (its instrument code) across the timeframe chosen by the user. The LSEG tool that Claude is instructed to call for this history is `tscc_historical_pricing_summaries`.